# How to guard Linked billing requests when `ANTHROPIC_API_KEY` might be set

This procedure applies to Claude Platform Linked billing (part of the Claude Platform OAuth beta), in a process that calls Claude with a customer's OAuth access token and where `ANTHROPIC_API_KEY` might also be set. Some clients send the key in that situation. The Claude API then authenticates with the key, and the request loses the token's restriction to a single customer. The guard controls who can be billed if that happens.

Add three things to every request from the process:

1. The `anthropic-user-profile-id` header, naming the customer's user profile. A connection record ties each customer's Claude organization to one of your user profiles.
2. `billing_policy` with `bill_to: "user_profile"`.
3. The `user-profiles-billing-2026-10-01` beta header.

If the key does go out, the result depends on what the request carries:

| The request carries | Outcome when it is sent with the API key |
| --- | --- |
| `anthropic-user-profile-id` and `bill_to: "user_profile"` | It fails, or the customer named in the header is billed |
| `anthropic-user-profile-id` only | Anthropic bills you |
| Neither | Anthropic bills you |

The middle row is the one to watch. Naming the user profile in a header does not move the charge to the customer. The billing policy has to accompany it.

Suppose a script runs the `ant` CLI with the customer's token in `ANTHROPIC_AUTH_TOKEN` on a machine that also exports `ANTHROPIC_API_KEY`. The CLI sends the key. A request with the full guard either fails or is charged to the named customer, while an unguarded one is charged to you. An SDK client that reads its token from `ANTHROPIC_AUTH_TOKEN` behaves like the CLI and needs the same guard.